# Pull Request: Detect Managed Agents Budget Pauses at the Session Level (Python)

## Problem

Our stream consumer for Claude Managed Agents flagged a budget pause only when a `session.thread_status_idle` event reported `budget_reached`. It missed a pause in which the thread's final request crossed the spending cap and also finished its turn. In that case the thread reports `end_turn`, while the session still reports `budget_reached`. The consumer marked the job complete although the session was paused at its cap.

## Background

A budget pause reaches the stream as three events, in this order:

1. `session.thread_status_idle`, once for each thread as it pauses
2. `session.usage`, a snapshot of cumulative usage and tracked list cost
3. `session.status_idle` with `stop_reason: budget_reached`

Only the last one carries the session-level stop reason, which is the value to key on.

## Change

```python
def wait_for_budget_pause(stream):
    last_usage = None
    for ev in stream:
        if ev.type == "session.usage":
            last_usage = ev
        elif ev.type == "session.status_idle" and ev.stop_reason.type == "budget_reached":
            return last_usage
```

Here `stream` comes from `client.beta.sessions.events.stream(session_id=session_id)`. Thread-level stop reasons are still logged but no longer drive any decision. Returning `last_usage` is safe because `session.usage` always immediately precedes the budget idle event.

## Notes for reviewers

Sessions that use dynamic workflows emit additional events. Every workflow run that the budget pauses gets `workflow_run.status_idle`, and later `workflow_run.status_running` when it resumes. This function ignores both, since it answers a question about the whole session. A follow-up change will use them to display the status of each run.